**Moving `gateway_token` to the URL fragment in a Claude for M365 manifest**

`gateway_token` is a credential, so in a Claude for M365 add-in manifest it belongs in the URL fragment after `#` instead of the query string after `?`. The edit removes the key from the parameters and appends it to the end of the URL:

```text
before: https://pivot.claude.ai/?gateway_url=https://ai-gateway.example.com/v1&amp;gateway_token=sk-gw-xxxxx&amp;m=excel3p-1.0.0.1
after:  https://pivot.claude.ai/?gateway_url=https://ai-gateway.example.com/v1&amp;m=excel3p-1.0.0.1#gateway_token=sk-gw-xxxxx
```

Make this change in both `SourceLocation` and the `Taskpane.Url` resource. Because the manifest is XML, each `&` stays written as `&amp;`.